In Keycloak, an agent that lacks a role still gets a token, and only the MCP server's audience and scope checks stop it. To verify this for a self-hosted Claude Managed Agents deployment's workload authorization grants, strip one role at a time from the test agent's user, which otherwise holds all scopes' roles. Call a tool requiring the missing role, and look for `did not accept` in the deployment log for that session. This procedure is the role removal test, and every change to roles calls for repeating it.